A materials buyer wants to know whether a part will actually come out of the bar called for on the print, with enough left to clean up the surfaces.

The Stock block of the geometry estimate contract, in the claude-for-manufacturing plugin (anthropics/claude-plugins-official), is where that is recorded. Two fields are required: `material`, as the drawing states it, and `source_ref`. Three degrade and may be null: `form` (bar, plate, round, casting), `size` (with units) and `fit_check`.

Her answer is in `fit_check`, which holds `part_envelope`, `cleanup_allowance` (with its unit and where it came from), a boolean `fits`, and `flag`, a string or null saying what does not fit or what fits only without cleanup. The worked example's block begins:

```yaml
stock:
  material: "4140 alloy steel bar, 2.5 in dia, MS-4140-BAR"
  form: round bar
  size: "2.5 in dia x 0.90 in cut length"
```